Present on the Claude API and on Claude Models on Google Cloud (Anthropic managed), yet missing from the Claude Platform on AWS lists for both the Messages API and Managed Agents: this is the data residency pattern of three models. A developer planning to control the inference geography with `inference_geo` should expect that gap on Claude Platform on AWS when using Claude Mythos 5, Claude Mythos 5.1 or Claude Mythos 5.2.